Hamid, the Owner of a sales agency's Claude Team organization, made a pipeline-review plugin available to everyone. The plugin bundles a connector, and he now wants to decide whether members may add it. He keeps searching the plugin's availability options for that choice.

The choice lives on another page. In Claude Team and Enterprise organizations, the connectors that members can add are chosen at **Organization settings > Connectors** (https://claude.ai/admin-settings/connectors). This covers connectors that come bundled with a plugin too. It is a separate control from plugin availability, the setting that makes a plugin hidden, available to install, installed for everyone, or required in claude.ai and Cowork. Hamid therefore has two decisions to make for this rollout: the plugin's availability under **Plugins & skills** (or **Plugins**), and whether members can add its bundled connector, on the **Connectors** page.